**Q: Our TypeScript Agent SDK host goes through a gateway set with `ANTHROPIC_BASE_URL`, and the gateway holds slow responses open with keep-alive pings. My host kills sessions when no content shows up for a while. Is there a better sign that the session is still alive?**

Use the `ping` stream events. While Claude Code's stream watchdog (the mechanism that aborts a request whose response body stops streaming after the headers arrive) waits out a response that such a gateway holds open with keep-alive pings, a host that sets the `includePartialMessages` option keeps receiving `ping` stream events. Read those frames as liveness instead of timing the session out on silence.

Check your version before depending on this. Before Claude Code v2.1.257, the frames stopped 5 minutes after the last real stream event.